Experimental features and new model capabilities reach developers on the Claude API ahead of the standard API through beta headers. Changing the effort level in the middle of a conversation, by placing `output_config.effort` on a `role: "system"` message, is one such feature, called per-message effort. A Messages API request that tries it without opting in gets a 400 error, `messages.N.output_config: Extra inputs are not permitted`, where `N` is the index of the `system` message. The header that opts in is `mid-conversation-output-config-2026-07-01`, passed in the Python SDK like this:

```python
betas=["mid-conversation-output-config-2026-07-01"]
```